Getting an approved Anthropic program to apply in Claude in Microsoft Foundry normally means linking the Azure subscription where Claude is used. Such a subscription becomes a linked cloud account, Anthropic's term for a cloud account that you've proved you administer, and Foundry is the only platform it covers. Check who the users are before you begin. If your customers reach Claude through your product on Claude in Microsoft Foundry, don't link the subscription yourself, because in that case your Anthropic account team links your Foundry organization.